Two tickets landed on the same day for a home-brewing supply shop's assistant. The first read, "Customers ask about new hop varieties, and we want answers with links." The second read, "We've written so many inventory, shipping and recipe functions that Claude should pull in only the ones a chat needs." A junior developer tagged both "search" and assumed one feature would close them.

Claude Platform has two similarly named tools that look for different things. The web search tool (for example, version `web_search_20250305`) looks out on the web and cites the results it finds, which suits the hop-variety ticket. The tool search tool looks for tools, discovering them and loading them on demand, which suits the ticket about the shop's own functions. The first ticket goes to web search and the second goes to tool search.